**MCP Inspector configuration: files, flags, and environment variables**

MCP Inspector configuration treats catalog files and config files as two distinct things, and it adds per-client flags and environment variables. Flags such as `--catalog`, `--config`, `--server-url`, `--transport`, and `--method` are defined by the client (web, CLI, or TUI) and not by the `mcp-inspector` launcher, and the three clients do not all define the same set. One of the environment variables is `MCP_AUTO_OPEN_ENABLED`; setting it to `false` stops the web client's launch command from opening its URL in the browser.